The finance and strategy team at Anthropic built four Claude Cowork skills, each encoding a query that the team kept re-running. An insight agent handles ad-hoc questions. A financial statements skill produces standard reports. A variance analysis skill explains deltas, meaning changes in the numbers, rather than only flagging them. A dashboard builder generates interactive HTML dashboards from a description of what the user wants to see.